**Scanner flagged something in our plugin that we consider acceptable**

*The Claude Plugins API shows `completed` with `fail` for our version. I haven't found what it objected to, and I suspect we'd be fine with it. What are my options?*

Start with the `reason` field of the version's `content_scan` object. When the scan is `completed` with `fail`, `reason` gives the main concern the scan found.

From there you have two routes. One is to change the files and store a new version. For an organization-owned plugin in a `manual` marketplace, that means uploading a version, and members can lose the plugin if it is not pinned. The other route is to accept the concern, which is done by allowing the failed scan in claude.ai.